**Adding and listing Zoom webinar registrants**

An integration that registers someone for a Zoom webinar sends a `POST`, and one that needs to see who has registered sends a `GET`. Both requests identify the webinar by its ID and go to the same REST API path. The Zoom plugin for Claude, a partner-built plugin in anthropics/knowledge-work-plugins, lists them in its webinars reference as "Add Registrant" and "List Webinar Registrants", both at `/webinars/{webinarId}/registrants`.

```bash
POST /webinars/{webinarId}/registrants
GET /webinars/{webinarId}/registrants
```